**I'm halfway through a port, and my OpenAI Agents SDK code has `Agent(name="Expense Approver", ...)`. Where does that name go in the Claude Agent SDK's `ClaudeAgentOptions`?**

It doesn't need to go anywhere, so you can drop it. In the Claude Agent SDK, `ClaudeAgentOptions` is a config value holding the model, tools and system prompt. It is not a named entity the way an OpenAI `Agent` is, which makes the `name=...` field unnecessary when you port a single-agent Python app.

Names do matter for subagents. If your app has those, their names go on `AgentDefinition`, the Claude Agent SDK's class for defining them, and not on the options object.